An image callout, in the catalog-listings skill of Anthropic's anthropics/commerce-agents repository, is written as text. The skill tells Claude, acting as the merchant agent for back-office staff, to describe the shot to add and what it should show. It also warns against writing the listing as though the photo exists, since the callout only describes a picture still to be added.